Hassan must pick a way to fence in the Claude Code agents used at his game studio. One engineer wants almost no setup, another wants the strongest walls available, and the build team worries about slowdowns.

The isolation technologies for Claude Code and Agent SDK deployments trade off isolation strength, performance overhead and complexity. The sandbox runtime offers good isolation with secure defaults, very low overhead and low complexity. Docker containers have low overhead and medium complexity, but their isolation strength depends on the setup. gVisor gives excellent isolation with correct setup, at medium/high overhead and medium complexity. Virtual machines such as Firecracker and QEMU also give excellent isolation with correct setup, with high overhead and medium/high complexity. For the minimal-setup engineer, Hassan suggests the sandbox runtime. For the strongest isolation he compares gVisor and VMs, noting that both ratings assume correct setup.